**Claude Code 1.0.0**

Claude Code 1.0.0 was the release, dated May 22, 2025, in which Anthropic made Claude Code generally available. The same version introduced two models, Sonnet 4 and Opus 4. It followed version 0.2.125, which had shipped one day earlier on May 21, 2025. To see which version of Claude Code is installed on a machine, run:

```bash
claude --version
```